Plenty of Python code parses things, and most of it is irrelevant to upgrading the `anthropic` SDK from 0.x to 1.x. A pydantic `.parse_obj` call, for example, is unrelated and needs no edit. What identifies a relevant match is a `stream=` argument on a `.parse(` call, since that combination marks a use of `messages.parse(stream=...)`, which has to be reviewed for 1.x.